Rafael marked his company's long product catalog for reuse, ran his script once, and saw nearly the same wait as before. He is about to revert the change.

That result is expected with prompt caching in the Claude API. The first call that includes `"cache_control": {"type": "ephemeral"}` on a content block creates the cache entry but gains nothing from it yet. All tokens still have to be processed, so the timing resembles a non-cached call; the difference is that those tokens are stored for future use. In the Claude Cookbook tutorial (August 14, 2024, `claude-sonnet-4-5`), the non-cached call took 6.86 seconds and the cache-creating call took 5.96 seconds.

Rafael should keep the change, check `cache_creation_input_tokens` in the response's usage stats to see how many tokens were stored, and then time a second call with the same catalog block.